Old warnings such as "never retry" can linger in an agent's stored context long after the situation that prompted them has passed. Some were written by people and some possibly by the model. Teams preparing for Claude Fable 5.2 should discard those whose justification has expired and give the remaining absolute rules an explicit scope and rationale. A deployment that is stuck already might be restarted after cutting back what it remembers. The places to clean are memory files, notes, and instruction files.